Message threads, the Messages API feature that lets agents send only what is new since the last turn, came with one performance figure in Anthropic's November 2, 2026 announcement. Anthropic reported that, with message threads on by default for most Claude Code users, requests with 500k to 1M tokens saw median time to first token (TTFT) drop by about 35%. The figure is a median and applies to requests in that size range.